**`type: "user.message"` and `type: "text"` in a Ruby session event**

`type: "user.message"` labels an event hash, and `type: "text"` labels the content hash nested inside it. Claude Ruby SDK v2, which uses API version `2026-10-21`, removed the enums of required fields that hold only one value, but a beta Claude Managed Agents request written as hashes still carries both keys:

```ruby
client.beta.sessions.events.send_(
  session.id,
  events: [{type: "user.message", content: [{type: "text", text: "Hello Claude!"}]}]
)
```

Array requests in the PHP SDK follow the same rule: they are unchanged and keep their `'type'` key.